**Q: I heard that using `inference_geo` on the Claude API adds 10%. So if I write `"global"` explicitly instead of leaving the field out, do I pay that too?**

You don't. The multiplier is tied to the value `"us"`, not to the presence of the parameter. A request with `inference_geo: "global"`, which lets inference run in any available geography, is billed at standard pricing. The 1.1x rate applies to US-only inference on Claude 4.6 and later models.

Leaving the field out isn't always the same as sending `"global"`. An omitted value falls back to the workspace's `default_inference_geo`, which might be `"us"`. The response field `usage.inference_geo` reports where inference ran. Models earlier than Claude 4.6 reject the parameter with a 400 error.